Rather than a program handed down from the top, the AI rollout at Cox Communications grew from what the company already had: champions were placed across its technology stacks, and teams were trained so they could train others. Accenture took this approach and went on to build the marketing and sales agents along with the harnesses that carry context and data systems, while Cox kept control of which priorities were most valuable. The June 29, 2026 Claude case study on Cox gives this account.